**The `contents` list in an MCP resource response**

`contents` is the list found in a Model Context Protocol (MCP) server's response when a client reads a resource. An MCP client typically needs only its first element, written `result.contents[0]` in Python. That element holds the actual resource data along with metadata such as the MIME type, which describes the kind of content returned.

```python
result = await self.session().read_resource(AnyUrl(uri))
resource = result.contents[0]
```